**Questions and Answers About D&B Digital Audiences**

*Who offers the plugin, and who is it for?*
Dun & Bradstreet offers D&B Digital Audiences through the Claude marketplace. Marketers and media teams are the users it names, and they use it to find and explore audience segments (groups that a campaign can be aimed at) directly within Claude.

*How does a user search for audiences?*
By writing in natural language. Dun & Bradstreet's listing says that this is how users discover relevant audiences, look into targeting opportunities and speed up the planning of campaigns.

*Does it cover only business audiences?*
No. The listing refers to both business and consumer audiences.

*Whose audience intelligence does it draw on?*
Two sources are named: Dun & Bradstreet and Eyeota. Eyeota is described in the listing as "a Dun & Bradstreet Company."

*How many tools does the plugin provide, and what are they called?*
There are five. Four concern taxonomy search by name: `atportal_taxonomy_search_request`, `atportal_taxonomy_search_status`, `atportal_taxonomy_search_download` and `atportal_taxonomy_search_download_status`. The fifth is `atportal_user_profile`.

*What tagline identifies it in the marketplace?*
The D&B Digital Audiences entry is headed "Discover the Right Audiences Faster," followed by an "Add to Claude" link.